Niklas Gustavsson, who is Chief Architect and VP of Engineering at Spotify, described his own working setup during his Office Hours interview with Boris Cherny, the creator of Claude Code at Anthropic. At the time of the interview he found himself "having five agents working in the background," meaning AI coding agents. He added that his way of interacting with them was very different from how he had worked a year or two earlier.